An office administrator at a plumbing firm worries that a wide search of the company inbox will drag in messages that aren't complaints at all. She asks whether a tighter search would give her boss a cleaner report on customer problems.

For Gmail searches of customer complaints, the review-reputation skill in Anthropic's Small Business plugin makes the opposite choice. It favors a broad keyword list and leaves the filtering to theme extraction, the step that groups customer messages under themes such as "Slow shipping." The skill's stated reasoning is that "over-inclusion is cheaper than a missed theme."

In practice, Claude is told to search with the full seed list of terms in the skill's `sources.md` file and to let theme extraction filter signal from noise. An irrelevant email can be dropped at that step, while a complaint that the search never found cannot appear in any theme.